**Baseline and follow-up runs in the scheduled repository reviewer**

The Claude Cookbook scheduled repository reviewer, built on the Python Claude Agent SDK, has two kinds of run. Its first run is the baseline: one full review of the repository. All later runs are follow-ups. A follow-up resumes the session from the run before it, starts from the findings the agent has already reported, and produces a short report. That report echoes the prior review's findings, which is how each follow-up proves that the earlier pass was carried forward.